The Unreal Reference Map is a file in the Zoom plugin, a partner-built Claude plugin kept under `partner-built/zoom-plugin` in Anthropic's knowledge-work-plugins GitHub repository. It sits in the plugin's `meeting-sdk/unreal` skill at `skills/meeting-sdk/unreal/references/unreal-reference-map.md`. The file summarizes Zoom's material on the Meeting SDK for Unreal and names two places that material comes from: the docs at https://developers.zoom.us/docs/meeting-sdk/unreal/ and the API reference at https://marketplacefront.zoom.us/sdk/meeting/unreal/MSDKUnrealSDKreferencedocs.html.